**Comparison: Three Tool Groups in the Runway (runway.team) Connector for Claude**

The Runway connector for Claude, which links AI agents to a Runway instance for mobile app releases, has tool names that begin with a verb. Sorting three groups of its tools by that verb shows how the groups differ.

| Verb | Fix requests | Builds and buckets | Organization, app and groups |
|---|---|---|---|
| get | `get_fix_request`, `get_fix_request_form_fields_settings` | `get_build_bucket`, `get_bucket_build`, `get_custom_ci_build_artifact_download`, `get_custom_ci_build_additional_file_download` | `get_org`, `get_org_metrics`, `get_app` |
| create | `create_fix_request` | `create_build_bucket` | `create_user_group` |
| delete | | `delete_build` | `delete_group` |
| approve | `approve_fix_request` | | |

Each of the three groups has one create tool among these names. The object differs in each case: a fix request, a build bucket or a user group.

Builds and buckets form the largest of the three groups, with six tools, and four of those are get tools. The organization, app and group set has five tools, three of which are get tools. Fix requests have four, split between two get tools, one create tool and one approve tool.

The create and delete names do not mirror each other exactly. In the build column, the create tool names a build bucket (`create_build_bucket`), while the delete tool names a build (`delete_build`). In the organization column, the create tool says "user_group" (`create_user_group`), while the delete tool says only "group" (`delete_group`).

Within these three groups, the approve verb appears once, in `approve_fix_request`.